**Stream helpers and tool runners at `schema_enforcement_failed`**

Stream helpers and tool runners in the Claude Python and TypeScript SDKs share an error with `client.messages.parse()` at `schema_enforcement_failed`, the schema mismatch stop reason on models later than Claude 5.5. A stream helper with an output format raises `pydantic.ValidationError` (Python) or `AnthropicError` (TypeScript) if the JSON is cut short. A tool runner with an output format can raise the same error. Tool calls that stay in the response aren't executed by the tool runner, apart from some exceptions.